Birdwatchers send snapshots to a field-journal app, and its developer has two ideas: let Claude Fable 5.1 describe each photo, and let it hand back an illustrated plate of the bird. A third wish is commentary on sightings reported in autumn 2026.

The first idea fits, because Claude Fable 5.1 accepts both text and images as input. The second does not, because the model's output is text alone, so the illustration has to come from somewhere else in the app.

The autumn sightings fall after both of the model's cutoffs. Claude Fable 5.1's training data cutoff is June 2026, and so is its reliable knowledge cutoff, meaning the date through which what it knows is most extensive and reliable. The developer can place those sighting reports in the request as input text instead of relying on the model to recall them.